**"Unable to connect to repository": two variants**

"Unable to connect to repository" in a Claude Code project comes with a second line that determines the next step. With "Claude couldn't reach GitHub to fetch your repository", wait a moment, then ask Claude in the project conversation to start a new thread (a new task session) for the same work. With "Claude couldn't access your repository or environment", your GitHub account needs push access to the repository and the environment must still exist. Check both in **Project settings > Environment** and retry. Projects are in public beta on Pro, Max, Ultra, Team, and Enterprise plans.